Claude's beta and research preview features, the ones Anthropic offers before general availability, do not come with a fixed experience. Anthropic iterates on them, and two inputs drive that work: how the features are being used, and what Anthropic hears from the people using them. The way such a feature behaves today may therefore differ from how it behaves later.